Team and Enterprise are the account types whose admins can let Claude answer questions about a GitHub repository without granting it the ability to make changes. The admins do the configuring, and the questions are asked in Slack. Anthropic's name for the product involved is Claude Tag, and the setting is its read-only access to GitHub repositories.